**Which beta header unlocks the effort setting in the orchestration mode example?**

None is required. Anthropic's orchestration mode example for the Claude API, which builds a session-level switch for fanning work out to parallel subagents, sets effort at the top level of each request, and that placement needs no beta header. The Python version picks its value with a constant:

```python
MODEL = "claude-opus-5-6"
EFFORT = "xhigh"
```

`xhigh` is one of the ordinary documented effort values. Nothing gets unlocked beyond them: no hidden level sits above the documented ones. The rest of the mode comes from two other pieces, a mid-conversation system message that turns it on and standing consent in the orchestration tool's description.